**Q: Test records sneak into our numbers all the time. How does data-context-extractor capture the rows we're supposed to leave out?**

Its data hygiene question covers this. Anthropic's data-context-extractor skill, found in the Data Analyst plugin of anthropics/knowledge-work-plugins, has Claude ask: "What should ALWAYS be filtered out of queries? (test data, fraud, internal users, etc.)" Claude then listens for three kinds of answer. The first is standard WHERE clauses that should always be included. The second is flag columns that indicate an exclusion, with `is_test`, `is_internal` and `is_fraud` as the listed examples. The third is specific values to exclude, such as `status = 'deleted'`.